Deeper or shallower thinking from Claude Sonnet 5.6, Claude Opus 5.5 or Claude Opus 5.6 is a matter of effort rather than of the thinking configuration. Those models have thinking permanently on, which makes two Java requests equivalent: one that leaves out `.thinking(...)` and one that passes `ThinkingConfigAdaptive`, the class for adaptive thinking. To change the depth in the Claude API Java SDK, put an effort level in an `OutputConfig` and attach it to the `MessageCreateParams` builder:

```java
.outputConfig(OutputConfig.builder()
    .effort(OutputConfig.Effort.LOW)
    .build())
```